**Glossary for builders of long-running Claude agents**

These terms come up when an agent on the Claude API mixes thinking, tools and long conversations.

**Signature.** Part of a thinking block. The API relies on cryptographic signatures to verify that thinking blocks are authentic. Whenever you post tool results with thinking enabled, the thinking block that accompanied the tool request goes back whole and unaltered, with its signature.

**Interleaved thinking.** Reasoning that happens between tool calls, including once tool results have come in. Any request that uses adaptive thinking gets it automatically. Under manual extended thinking, whether it is supported varies by model.

**Adaptive thinking.** The mode in which Claude determines its thinking allocation dynamically, so thinking token usage differs from one request to the next.

**Tool search tool.** A way to defer tool definitions. Definitions are part of the request and take up context window space, so deferring them reduces what the tools themselves consume.

**Context awareness.** The ability of a model to track how much of its context window remains during a conversation. It exists on Claude Sonnet 4.5 and Claude Haiku 4.5 only.

**Anthropic-operated and partner-operated platforms.** A distinction that matters for model retirement. Claude Sonnet 4.5, one of the two context-aware models, is retired on the platforms that Anthropic operates. Platforms run by partners set retirement schedules of their own, so the model's status there is a question for each partner.